**Bug triage: "newly set up" counter reports 40 channels every night**

*Component:* a nightly PHP job that calls the Claude Tag API (beta, available to Claude Enterprise organizations only).

*Reported behavior.* The job sends Set Up Slack Channel for the same 40 channels, passing Slack's workspace ID and channel ID as that request requires. It counts each `200` response as a channel that was just set up, so the dashboard claims 40 new channels daily.

*Root cause.* The status code can't separate the two cases. For a channel that already has a Claude Tag settings record, Set Up Slack Channel returns the existing channel with `200`, exactly as for a first setup. It applies the settings in the request and leaves every other setting alone. Some of the 40 were never new to the job either: a person can set a channel up in claude.ai, and Claude's first use in a channel also sets it up, usually when someone adds Claude to it in Slack.

*Fix.* Look the channel up first with List Slack Channels. Its `slack_workspace_id` parameter is required, and `slack_channel_id` narrows the result to one channel. The PHP SDK names them `slackWorkspaceID` and `slackChannelID`. With both supplied:

- One item: already set up, so don't count it.
- Empty list: not set up under those IDs. A channel shared with a whole Enterprise Grid might be stored under the Grid's ID, so check there before counting it as new.
- `404`: the workspace isn't ours, or it is a Grid workspace that isn't set up.

*Side note.* Any setting that the job sends is applied again on each run.